Before a behavior check is trusted, it is tried on code that was broken on purpose. After that it stays running through the entire migration, right up to the finish, with the old code acting as the executable spec it measures against. The Claude Code Migration Kit sets these conditions for its judge, whether that is an existing test suite or a portable parity harness, in Step 6, "Match behavior."